Adoption analytics for a Claude Code self-hosted environment, a Team and Enterprise public beta, can break sessions down by where they started: `ios`, `desktop_app`, `web_claude_ai`, `claude_code_cli`, `scheduled_trigger`, and so on. From Claude Code v2.1.229 onward, wrapper scripts and lifecycle hooks on the runner all receive one identical value, captured when the session was created. Sessions whose surface wasn't recorded or recognized have no value at all. Labelling is fine, but authorization decisions shouldn't depend on it. The variable to read is `CLAUDE_RUNNER_CLIENT_PLATFORM`.